**Q: On call and puzzled: `anthropic-fast-output-tokens-remaining` was far from zero, the input counter too, and the Claude API still sent back a `429` on a fast mode request. Bug?**

Probably not. Fast mode, the `speed: "fast"` option for quicker output, has ramp limits of its own in addition to its rate limit. After a sharp increase in fast mode usage, requests can return a `429` even though you're still under your fast mode rate limit.

That means a `429` alone doesn't prove the rate limit is exhausted. Look at your recent fast mode traffic: if it jumped steeply shortly before the errors, for example because a large job started, the ramp limits can explain what you saw.